**Checking whether Claude actually used your skill**

The sign that a skill was loaded is its name appearing among the steps of Claude's reply, and collapsed steps need expanding before you can see it. For a skill made from a project in Claude Desktop for Claude for Government, run this check in a fresh conversation that is not inside the project. A missing name calls for a more specific skill description and another attempt. The message to send is one of the test requests Claude suggested.